Deleting chats on Claude Team and Enterprise plans

Chat deletion on Claude Team and Enterprise plans removes a conversation from the user's visible history, meaning the past prompts and conversations shown in the product. The stated effect of deleting a chat concerns that visible history. Anthropic also retains data in its backend systems, so a chat disappearing from view should not be read as proof that nothing is retained there.